Staff at a public aquarium create a Slack channel for each new exhibit. A C# service adds Claude to the channel on day one and adjusts its configuration later. The developer wants to know when the configuration block must be in the request and how full it has to be.

In the Claude Tag API (beta, Claude Enterprise organizations only), that block is the `settings` object, named `Settings` in C# and Go. Update Slack Channel and Update Slack Workspace require it. Set Up Slack Channel accepts it without requiring it, so the day-one call can omit it.

Inside the object, each of the six settings is optional: `Enabled`, `Instructions`, `Model`, `EnvironmentID`, `GuestPolicy` and `ReplyMode` in C#. A later update can send only `Instructions`. Responses differ from requests here, since a response always holds all six settings, however few were sent.